**Which MCP tool field serves which purpose**

To identify a tool uniquely, a Model Context Protocol server sets `name`, and to state what parameters it expects, the server supplies a JSON Schema in `inputSchema`. MCP 2026-07-28 marks the remaining fields as optional. A display label goes in `title`, an explanation of what the tool does in `description`, and interface icons in the `icons` array. The output's structure can be declared in `outputSchema`, and behavioral properties in `annotations`.

```json
{
  "name": "get_weather",
  "title": "Weather Information Provider",
  "description": "Get current weather information for a location",
  "inputSchema": {
    "type": "object",
    "properties": {
      "location": { "type": "string", "description": "City name or zip code" }
    },
    "required": ["location"]
  }
}
```